To have Claude Code know a project's working habits without restating them in each prompt, write them down in a markdown file that it picks up on its own whenever a session begins in that directory. Good content is what you would tell a skilled colleague joining the team: the team's way of working, the things to steer clear of, and the location of key parts. That file is named `CLAUDE.md`, and no manual attachment or prompt reference is required for it to load.